A hotel group runs a back-office assistant on the Claude API. Over a year, its departments have written 26 separate bundles of procedures and scripts covering housekeeping, events, payroll reports, and more. The developer planned to attach all of them to every call.

Those bundles map to Agent Skills, organized folders of instructions, scripts, and resources that are listed in the `skills` list of the Messages API `container` parameter. One request can include up to 20 Skills, so all 26 will not fit together.

The application can choose a relevant subset per call, such as the event-related Skills for a banquet question, and keep the list at 20 entries or fewer. Each entry gives a `type` and a `skill_id`, with an optional `version`, and the request includes the code execution tool in `tools`.